The `anthropic.chat.completions.create` span was added to Claude API tracing on December 15, 2026. It represents a request to the OpenAI-compatible endpoint, `POST /v1/chat/completions`. What a telemetry destination receives depends on its setting: a destination set to Full content also gets the prompts and responses of these requests along with the spans.